A failed attempt to delete, update, or add an OpenTelemetry destination on the Claude API can come from the wrong credential going out with the request. You may have signed in or supplied a token, but the Claude SDK and the CLI send an API key in its place if they find one in the `ANTHROPIC_API_KEY` environment variable. Leave that variable unset for destination management, clearing it first if it has a value:

```bash
unset ANTHROPIC_API_KEY
```